A print shop's job tracker has a small tool server that runs as a process on the front-desk computer and talks over standard input and output. The owner's developer wants Claude to use it from Messages API calls, but finds no field for a launch command, only one for a web address.

That reflects a limit of the MCP connector, the beta feature that links the Messages API to remote Model Context Protocol (MCP) servers. Local STDIO servers cannot be connected directly. The server must be publicly exposed through HTTP, and either transport works: Streamable HTTP or SSE.

Once the job tracker's server is publicly reachable over one of those transports, it can go in the `mcp_servers` array. The `url` must start with `https://`:

```json
{
  "type": "url",
  "url": "https://jobs.example.com/sse",
  "name": "job-tracker"
}
```